Candid, the Claude marketplace plugin for researching nonprofits and funders with Candid's data, provides six tools. Its listing names them in this order:

- `knowledge_resources`
- `identify_mentioned_organizations`
- `search_organizations`
- `taxonomy_terms`
- `identify_locations`
- `current_date`

Two of the six names begin with `identify_`, and two end in `_organizations`, with `identify_mentioned_organizations` falling into both groups.